**Q: We eventually want our own branded meeting screen in our macOS Zoom app. My lead says to get things working with Zoom's standard interface before building it. Is she right?**

She is, according to the Meeting SDK macOS 5-Minute Preflight Runbook in the partner-built Zoom plugin (anthropics/knowledge-work-plugins repository). Its advice reads: "Choose default/full UI first, then move to custom UI after stable join/start." Join/start here means joining a meeting or starting one through the Zoom Meeting SDK. So the order is to embed the SDK with its default, full interface, get joining and starting to work reliably, and only then begin the custom UI. The runbook places this advice in its first check, the one that confirms the integration surface.